**My manager asked me to look into "ticket routing with Claude." I'm new to support tooling. What does that actually involve?**

Ticket routing with Claude means using the model, through the Claude API, to classify customer support tickets by intent, urgency and other criteria. Intent is what the customer wants, such as a password reset or an order status update.

The work runs in two stages. You begin by writing a classification prompt, the instructions that tell Claude how to categorize a ticket, and deploying it. After that you evaluate how well the routing performs and improve it. Plan for that second stage from the start, because evaluating and improving the routing is part of the workflow along with the initial deployment.